A platform administrator rolled out a mandatory pre-command check to every engineer's Claude Code through managed policy settings. She then heard that a one-line setting switches off all automatic scripts, and she worries that anyone could use it to skip her check.

The setting is `disableAllHooks`, which temporarily disables hooks, the handlers Claude Code runs automatically at specific points in a session. It respects the managed settings hierarchy. When an administrator has configured hooks through managed policy settings, an engineer who writes `"disableAllHooks": true` in user, project, or local settings can't disable those managed hooks, and her check keeps running.

The rule also tells her what to do if she ever needs to pause the check herself, for instance while repairing its script. Only `disableAllHooks` set at the managed settings level can disable managed hooks, so she has to set it there.